`external_user_details.country` on a Claude Platform user profile records where the end customer is: it's their country, not yours. The neighboring field `reference_id` takes your own stable identifier for that end customer, and the value doesn't have to be unique. This Anthropic Python SDK call sets both for a US end customer:

```python
import anthropic

client = anthropic.Anthropic()

profile = client.user_profiles.create(
    external_user_details={"reference_id": "cust-8f2a1c", "country": "US"},
)
```